The tool list handed to the SDK session tool runner in Claude Managed Agents follows one inclusion rule and one exclusion rule. The runner, offered in Python, TypeScript and Go, executes tool calls in your client. Include every custom tool that this client answers. On a `cloud` environment, exclude the agent toolset (`agent_toolset_20260401`, with `bash`, `read`, `write` and the other built-ins) without exception. Anthropic runs those commands in the session's sandbox, and a runner given the toolset would run them on your machine too.